Lena, a product manager, is drafting a launch plan for her team's Zoom app. Her director assumes the app can be listed publicly the moment engineering finishes, and she needs to know what stands between finished code and release.

A review stands in between. According to the Marketplace reference in the Zoom plugin, a partner-built Claude plugin in Anthropic's knowledge-work-plugins repository, publishing to the Zoom App Marketplace takes five steps:

1. Complete app configuration.
2. Submit for review.
3. Address feedback.
4. Get approved.
5. Go live.

Going live comes last and follows approval, so finishing the code does not list the app. Lena's plan should include the submission, work on reviewer feedback, and approval before launch day. Her team's first task is completing the configuration, since submission comes after it.